**One credential across all our workspaces: acceptable if every session has a spending cap?**

It would be simpler to manage. We use Claude Managed Agents (beta) for both internal jobs and an agent that reads customer tickets.

**Answer:** The caps don't cover this risk. A budget limits spending, and it places no limit on what the agent does before reaching the cap. Workloads with different trust levels belong in separate workspaces, with each workload confined to one. Where you can, confine it with a Workload Identity Federation rule that is enabled only in that workspace. Otherwise, use an API key scoped to that workspace. A workload with access to several workspaces is able to act in any of them.